**Saving personal Claude data before it is deleted in a domain claim**

A record of your personal Claude data can survive the account's closure under an Enterprise domain claim, though only as a personal file: the organization's workspace can't import it, and it omits the files in your artifacts and the originals you uploaded. One route is exporting from Settings > Privacy before you decide. The other is a link, emailed after closure, that lasts 24 hours and might open just once, so download right away. Claude for Teachers and FERPA-covered accounts receive no link. To request it, select "Download your data" after choosing "Start fresh."